**Q: We applied through the EFS application purely to use Covered Models under Legacy ZDR. What's the shortest way through setup on Claude Platform?**

Finish setup without the terms. What you're describing is the data retention exemption, which lets an organization that already has Legacy zero data retention (Legacy ZDR) use supported Covered Models, the models that require data retention, under Legacy ZDR.

In the Verification Portal's Enterprise Frontier Safeguards (EFS) setup, mark each organization by its real use. If the EFS terms appear, click **Finish without terms**, or **Cancel** if that button is missing. The eligible organizations that you marked **Internal use** get the exemption.

The exemption has limits: it doesn't turn Legacy ZDR on, and it covers only internal use organizations that don't have HIPAA readiness turned on.